**Developer on the team, asked to wire up our encryption key for Claude Platform. Can I?**

*I build against the Claude API daily, but I've never touched the admin side. What access do I need, and can it be done from code?*

That depends on your role. Setting up customer-managed encryption keys (CMEK) on Claude Platform requires Organization Admin, so either you hold that role or someone who does needs to perform the setup. CMEK means Anthropic encrypts certain data at rest with a key created in your own AWS KMS, Google Cloud KMS, or Azure Key Vault.

Code is an option: on Claude Platform, the Admin API can add an encryption key and attach it. Review any script before running it, since an attached key can't be removed or replaced.